**Q: I assumed the Extend plugin for Claude has no webhook tools, since it's operated from chat. Am I wrong?**

Yes, that assumption is mistaken. Although Extend's Claude marketplace listing describes parsing, extracting, classifying and splitting documents from chat, its tool list also includes four webhook tools. They form two pairs. For webhook endpoints there are `create_webhook_endpoint` and `delete_webhook_endpoint`. For webhook subscriptions there are `create_webhook_subscription` and `delete_webhook_subscription`. Each of the two objects, the endpoint and the subscription, thus has one listed tool with `create_` in its name and one with `delete_`. These sit in the same list as the plugin's document tools, such as `create_extractor` and `classify_document`.